**Where's the line between "can't tell" and "dropped" when testing Claude API latency changes? They both sound like "didn't work".**

Measurement noise draws the line. In a measured latency search, a change is "can't tell" when its quality is within the noise of the bar or its seconds are within the noise. It stays in play only where the point estimate is favorable. A change is "dropped" when it fails the quality bar, or the limit on the second wait (a wait tracked besides the chosen one), by more than the noise, or when it makes what it targets measurably worse. A favorable "can't tell" change gets another look in the combinations, added to the kept set.